Search indexes from before key setup are one category of Claude Enterprise data that a customer-managed encryption key (CMEK) doesn't encrypt. Content that was indexed before your key took effect stays under Anthropic's key until it's updated or deleted. Revoking your key doesn't lock that indexed content. The key takes effect up to a day after you add it.